**A slow, costly contract helper**

Priya builds a tool for a property management firm. Every time a leasing agent asks something, her server sends Claude the same long lease template along with the new question. Answers take longer than agents like, and the bill keeps growing.

Prompt caching, a Claude API feature, fits this pattern. It saves the computational work Claude did on a previous request and reuses it when the same content is sent again, which speeds up responses and reduces the cost of text generation. Priya's first request writes the work on the lease template to the cache, and follow-up requests read from it.

The benefit applies only to content that is sent repeatedly. By default, cached content lives for 5 minutes, and each reuse refreshes that timer at no extra cost.